**Attaching a TypeScript function to agent tool calls**

For a TypeScript function to run ahead of Write and Edit tool calls in the Claude Agent SDK, add an entry under `PreToolUse` in `options.hooks` when calling `query()`. Each entry holds a `matcher` and a `hooks` array of callbacks. The function itself is written as `async (input, toolUseID, { signal }) => {...}` and typed as `HookCallback`, imported from `@anthropic-ai/claude-agent-sdk`. With a callback named `protectEnvFiles`, the options read:

```typescript
options: {
  hooks: {
    PreToolUse: [{ matcher: "Write|Edit", hooks: [protectEnvFiles] }]
  }
}
```